Priya, who builds tools for a board-game café, has written the HTML for a dice display and stored it in a string called `DICE_HTML`. Her JavaScript MCP server still has no way to hand that markup to Claude.

She needs an MCP App resource. An MCP App is interactive UI that an MCP server renders inside a Claude conversation, and `registerAppResource` from the MCP Apps SDK (`@modelcontextprotocol/ext-apps`, 1.x) registers the resource that serves its HTML. The call goes inside `buildServer()`, ahead of `return server;`. It takes five arguments: the server, a resource name, the `ui://` URI, a metadata object holding a description, and an async callback that returns the contents.

```js
const DICE_UI = 'ui://quickstart/dice';

// inside buildServer()
registerAppResource(server, 'Dice view', DICE_UI, { description: 'Interactive view for roll_dice' }, async () => ({
  contents: [{
    uri: DICE_UI,
    mimeType: RESOURCE_MIME_TYPE,
    text: DICE_HTML,
    _meta: { ui: { csp: { resourceDomains: ['https://unpkg.com'] } } },
  }],
}));
return server;
```